A small business owner who wants the same numbers again and again should only have to describe them once. To make that possible, a description in ordinary language is converted into defined metrics, the figures are drawn from connected data sources, and the results arrive as a summary in chat plus an Excel (XLSX) workbook. Because the definition is stored, later runs can happen on request or on a schedule. This is the job of report-builder, a skill in Anthropic's Small Business plugin, which lives in the anthropics/knowledge-work-plugins repository on GitHub.